**A directory plugin's local MCP server starts although the setting is `false`**

An administrator of Claude Desktop on 3P may see a local MCP server from an organization plugin running after turning a related setting off. That is expected for plugins deployed through the system-wide `org-plugins/` directory. Apart from servers packaged as desktop extensions in `.mcpb` or `.dxt` files, their local servers are started even with a value of `false` for the setting in question, `isLocalDevMcpEnabled`.